# Incident review: local scripts failed after a Safety Case investigation

**Setting.** An engineer with the admin role on Claude Platform was asked to read the flagged messages of a Safety Case, a case that Anthropic sends an organization to investigate. She used the Safety Cases API (beta, part of the Compliance API) from her laptop.

**What happened**

1. She signed in for an access token with the `flagged_messages:read` scope:

   ```bash
   ant auth login --profile flagged-messages --scope flagged_messages:read
   ```

2. Before her first read she noticed `ANTHROPIC_API_KEY` was still exported in her shell. The CLI and the SDK obtain the token from the sign-in (or, for a workload, from federation settings), and that variable overrides it. She unset it, along with `ANTHROPIC_AUTH_TOKEN`, and checked for any other overriding variable.
3. She read and saved the messages, then closed the terminal without logging out.
4. The next morning, unrelated scripts that depended on her active profile began to fail.

**Cause.** The sign-in command sets `flagged-messages` as the active profile for every client on the computer, not only for the terminal where it ran. That profile's token is limited to reading flagged messages, so any other request sent with it fails.

**Fix.** She logged out of the profile and switched back to the CLI profile she had used earlier:

```bash
ant auth logout --profile flagged-messages
```

**Change to the team's procedure.** Logging out is now the last step of each investigation. A colleague whose computer has no profile other than `flagged-messages` uses `ant auth logout --all` for that step instead.